**Ratehub Mortgage: comparing its intended users with its tools**

The Ratehub Mortgage plugin for Claude compares mortgage rates in Canada. Its marketplace listing names three intended audiences and four tools. The table pairs them by name.

| Situation | Named as an intended user? | Tool with the matching name |
|---|---|---|
| Buying a first home | Yes, first-time home buyers | `get_purchase_rates` |
| Renewing a mortgage | Yes | `get_renewal_rates` |
| Refinancing | Yes | `get_refinance_rates` |
| HELOC (home equity line of credit) | Not among the three groups named | `get_heloc_rates` |

These four are the tools that the listing shows for the plugin.

Ratehub describes the service in the same way for buyers, renewers and refinancers. It says that the plugin locates the lowest fixed and variable rates offered by the Big Banks and top mortgage lenders, and that real-time rates can be compared side by side.

The example prompts in the listing reflect that description. For fixed rates, the suggested question is "What is the best 5-year fixed rate from top 6 banks?" For variable rates, it is "Show me the best variable rate options for a $600K mortgage in B.C". A third example names no rate type and asks about one province at the present moment: "What are the lowest mortgage rates in Ontario right now?"